An IT support technician opens his old setup notes while helping a colleague. The notes say to register a server as "global" or as "project", and the labels his colleague mentions don't line up with them.

The mismatch traces back to Claude Code 0.2.49, which renamed the scopes for MCP servers. A scope is the level at which an MCP server is added to Claude Code, Anthropic's terminal coding tool. In that release, the previous "project" scope became "local", and the "global" scope became "user".

Notes written before 0.2.49 therefore need translating: old "project" means "local", and old "global" means "user". The technician should take extra care with the word "project", because version 0.2.50 reused it for a new scope that stores servers in `.mcp.json` files.